Claude Managed Agents divides responsibility between Anthropic and the customer, and at ABC Legal the split matches how CTO Brandon Fuller wants to run things. Anthropic's managed infrastructure owns everything that makes an agent run: the execution loop, sessions, memory, the console and the models themselves. ABC Legal owns the prompt, the tool list, the trigger logic, the audit trail and the feedback loop on outcomes. This account comes from Anthropic's customer story dated August 17, 2026.